`AnthropicGoogleCloud` and its per-language equivalents serve Claude Models on Google Cloud (Anthropic managed). Migrating to Claude Models on Google Cloud (Google managed) means installing the SDK package that provides the Google managed client and then swapping the client:

| SDK | Replace | With |
| --- | --- | --- |
| Python, TypeScript | `AnthropicGoogleCloud` | `AnthropicVertex` |
| C# | `AnthropicGoogleCloudClient` | `AnthropicVertexClient` |
| Go | `googlecloud.NewClient()` | `vertex.WithGoogleAuth()` |
| Java | `GoogleCloudBackend` | `VertexBackend` |
| PHP | `Anthropic\GoogleCloud\Client` | `Anthropic\Vertex\Client` |
| Ruby | `Anthropic::GoogleCloudClient` | `Anthropic::VertexClient` |
| Rust | `google_cloud::Client` | `vertex::Client` |

For cURL, the URL, the headers, and the body all have to be new.